The `description` of an Agent Skill on Claude Platform works together with its `name` as the Skill's metadata. Claude consults this pair when it determines whether to trigger the Skill in response to the current task. That role makes both fields particularly critical. At startup, only the metadata of all Skills is pre-loaded, and Claude reads the main `SKILL.md` file only when the Skill becomes relevant. Authors should make sure the two fields clearly convey what the Skill does and when it should be used.